JPMorganChase expanded Claude Code to more employees across the firm, as reported in an article dated Nov 9, 2026. The article, headlined "JPMorganChase expands Claude Code to more employees across the firm", was listed on Anthropic's Claude enterprise announcements page, which covers how enterprises and partners are adopting and building with Claude.